**Won't reviewers see the same generated page twice if it's both in a code fence in Claude's reply and listed as an attachment?**

It renders only once. The full viewer for `/claude-api hillclimb` eval reports follows a rule called "one slot per artifact." As soon as a trace turn has `attachments`, the inline-render toggle for fenced blocks in that turn's text is switched off.

```json
{"role":"assistant","content":"...","attachments":[{"kind":"html","ref":"v2/out/case_3.html"}]}
```

Here the page displays below the turn from the attachment, and any fenced `html`, `svg` or `json` in `content` stays plain source. List the output a single time in `attachments` and leave the response text as it is. The suppression is per turn, so assistant turns without attachments keep their "> Render" toggle.